**Public or Private when creating a Claude project**

*New to the Team plan. I'm making my first project in Claude and it wants me to choose who can see it. What are the choices?*

On Claude Team and Enterprise plans, a new project starts with one of two visibility settings. Public opens it to everyone in your organization, who can all view and use it. Private limits viewing and use to the members who have been invited. The Public option assumes that your organization has public projects enabled, since they can be disabled. This choice only sets the initial visibility, and you can switch a project you created from one setting to the other at any time.